# Comparing the three URL sources of web_fetch in anthropic_beta_agent

In the Anthropic Terraform provider's `anthropic_beta_agent` resource, which describes a Claude Managed Agents agent, the block `tools.agent_toolset_20260401.configs.web_fetch.url_sources` determines which sources supply URLs that the web_fetch tool is allowed to fetch. It holds three optional attributes. They share a default of "all" but differ in what they cover and in how finely they can be set.

| Attribute | What it covers | Settings | Names allowed in a list |
|---|---|---|---|
| `client_tool_results` | Results of custom tools | "all" (default), "none", an `only` list, an `except` list | A custom tool in the same `tools` array |
| `server_tool_results` | Results of the web_search and web_fetch tools | "all" (default), "none", an `only` list, an `except` list | "web_search" or "web_fetch" |
| `user_input` | URLs in the text of user messages | "all" (default), "none" | No list is accepted |

The two tool-result attributes have matching shapes. Both `client_tool_results` and `server_tool_results` express their setting through four optional nested attributes called `all`, `except`, `none` and `only`. An `only` list names the tools whose results contribute URLs, while an `except` list names the tools whose results do not.

Where they part is in the names they accept. A list under `client_tool_results` may refer only to custom tools declared in the agent's own `tools` array. A list under `server_tool_results` is limited to two possible names, "web_search" and "web_fetch".

By contrast, `user_input` is an on-or-off choice: either URLs written in user messages may be fetched ("all") or they may not ("none").

The provider is in public beta, and its README warns that breaking changes may require configuration updates.